Picture a request that has finished: the model has produced its response, and both the prompt and that response now sit in the customer's bucket. Anthropic then promptly deletes them on its side. What remains is in storage the customer brought, under access policies and audit logging the customer controls. This bring-your-own-storage model is how the Enterprise Frontier Safeguards (EFS) beta works on Claude Platform on AWS.